**Withdrawing the wait tool after all async calls finish**

Finished calls don't free a Claude Messages API conversation from needing the wait tool. While any running or late `tool_result` remains in `messages`, the tool must still be available at the end of the conversation. Two mid-conversation tool changes can break this rule: a `tool_removal` block that withdraws the tool, and a `tool_addition` block that replaces it with a custom tool named `wait`. Either one leads to a 400 error containing `must leave the wait tool available after its last message`.